Qt/GTK Integration (Linux) is an example page in the video-sdk skill of the Zoom plugin, a Claude plugin kept at `partner-built/zoom-plugin` in the anthropics/knowledge-work-plugins GitHub repository. The page describes the pattern to use when a developer is embedding the Zoom Video SDK for Linux into a native desktop UI that already exists, such as an application built with Qt or GTK. Its path inside the plugin is `skills/video-sdk/linux/examples/qt-gtk-integration.md`.